A school district's enrollment planner is looking at five years of monthly figures for a dozen schools. The rows are accurate, but she cannot see the shape of the change by scanning them.

The last step of the `/analyze` skill in Anthropic's Data Analyst plugin, "Visualize Where Helpful," covers this. It applies on one condition: a chart would communicate the results more effectively than a table. When that holds, the skill tells Claude to use the `data-visualization` skill to select the right chart type. Claude is then to generate a Python visualization or build the chart into an HTML dashboard, following visualization best practices for clarity and accuracy.

Her multi-year comparison is the kind of case where a chart may read better than rows. Because the step is conditional, the skill does not call for a chart with every `/analyze` answer.